Quitting Claude Desktop with Claude Code session windows still open stopped meaning that those windows stayed closed afterward. From v1.26832.0 (2026-08-06), the next launch of the app brought back whichever of them had been open at quit. This addition to Code in the desktop app is called session-window restore.